# Code review: a Python report on Claude Academy progress

This Python function formats one Academy Enrollment, the record of a member's progress in one Claude Academy course. The parsed JSON comes from the Claude API endpoint `GET /v1/organizations/academy/enrollments`, which requires an Admin API key scoped `read:academy`. It is open to Claude Enterprise organizations, but not to Claude Platform (Claude Console) organizations or those with HIPAA readiness enabled.

```python
def row(e):
    who = e["actor"]["user_id"]
    done = e["status"] == "completed"
    return who, e["course_title"].upper(), done, e["badge_issued_at"][:10]
```

**Comment 1: the status comparison never matches.** `status` is an object such as `{"type": "enrolled"}`, so comparing it with a string always fails. Read `status["type"]`, and count any type that the code does not recognize as not completed.

**Comment 2: the actor is read blindly.** Today's shape is `user_actor`, with `user_id` and `email_address`, but other types can be added. Check `type` before touching the other keys.

**Comment 3: the title can be missing.** `course_title` normally holds the current English title, for instance "Claude Code 101". It is null when the organization is no longer offered the course, and `.upper()` would then crash.

**Comment 4: not everyone has a badge.** `badge_issued_at` is an RFC 3339 timestamp like `2026-12-08T18:04:10Z`, the same format as `created_at` and `updated_at`, but it is null until a badge exists.

The revised version handles all four cases:

```python
def row(e):
    actor = e["actor"]
    who = actor["user_id"] if actor["type"] == "user_actor" else None
    done = e["status"]["type"] == "completed"
    title = e["course_title"] or e["course_id"]
    badge = e["badge_issued_at"]
    return who, title, done, badge[:10] if badge else None
```